**The `if file_ids:` check and its debug branch (Python)**

`if file_ids:` is the guard that the Claude Cookbook Skills tutorial (October 14, 2025) places before any download of files generated with the beta Skills feature. The list comes from `extract_file_ids`, a helper in the cookbook's local `file_utils` module. If it is empty, the `else` branch reports that no files were found and lists the `type` of every content block in the response.

```python
file_ids = extract_file_ids(excel_response)
if file_ids:
    results = download_all_files(
        client, excel_response, output_dir=str(OUTPUT_DIR), prefix="budget_"
    )
else:
    print("❌ No files found in response")
    for i, content in enumerate(excel_response.content):
        print(f" {i}. {content.type}")
```